A research group can start with a single seat and grow to 25, which is the full range permitted on the Claude Team plan for scientists. A lab of 12 people fits within that range, while a group wanting 30 seats exceeds the maximum. The plan, which discounts Claude Team for verified academic and non-profit labs, is intended for small research groups.